**Troubleshooting: input tokens went up after enabling the text editor tool**

*Symptom.* You added Claude's text editor tool (`text_editor_20250728`, named `str_replace_based_edit_tool`) to a Messages API request. The prompt is unchanged, yet the request consumes several hundred more input tokens than it did before.

*Cause.* This increase is expected. The text editor tool, which lets Claude view, create and edit text files, needs a fixed number of input tokens in addition to the base tokens of the request. The amount depends on the model:

| Model | Extra input tokens for `text_editor_20250728` |
| --- | --- |
| Claude 4.7 and later models | 974 |
| Claude Mythos Preview | 974 |
| Claude 4.6 and earlier models | 745 |

These tokens follow the pricing structure that other Claude tools use. Input and output are billed at the standard token prices of the model that handles the request.

*If the increase appeared after a model change.* Moving from Claude Opus 4.6 to Claude Opus 4.7 crosses the boundary in the table, so the tool's overhead rises from 745 to 974 tokens, a difference of 229.

*If the increase is larger than the table shows.* Look at what else is in the `tools` array. The text editor tool can be sent together with other Claude tools, and the 974 or 745 figure covers the text editor tool alone. Your estimate has to include the additional token usage of every tool in the request.

*Fix.* List each tool that the request includes, add up their extra input tokens for your model, and update the estimate. While reviewing the list, confirm that each tool's version matches the model that you are calling.